Four sandbox values files are open on an engineer's screen: old and new copies for the staging and production environments of a subtitle-timing tool. Only the production pair mentions how many days agent files are kept. He wants automatic deletion paused during a rollback and asks which files to edit.

In self-hosted Claude Managed Agents, that deletion of idle sessions' `/workspace` files is called idle cleanup, and a value of `0` turns it off. The change goes into both releases' files so that cleanup stays off whichever release starts.

On Kubernetes, he first writes down each `dispatcher.retentionDays` value from the new sandbox values files, since he'll put those numbers back later. Then he sets it to `0` in each old and new file that already sets it. Here that means the two production files, while the staging pair stays untouched.